A forestry-management company has accounts on both AWS and Google Cloud. Its developer means to begin safeguarding a Claude timber-inventory assistant and settle where the storage goes when a screen asks.

With Enterprise Frontier Safeguards (EFS), in beta on Claude Platform, that choice comes before setup starts. The developer picks Amazon S3 or Google Cloud Storage, picks the cloud account that will own the bucket, and confirms that the region is a supported one for that provider.

Location has a cost angle. Anthropic reads from and writes to the bucket from its own regions, which can affect network transfer costs. Anthropic doesn't charge for EFS, so any applicable transfer shows up on the cloud provider's bill, next to storage, reads, writes and key operations.